Appliance makers license a white-label warranty assistant, and each wants it on a different cloud. The vendor hopes to maintain one feature set.

These Claude features are GA on the Claude API, Claude Platform on AWS, Amazon Bedrock, Vertex AI and Microsoft Foundry:

- Messages, streaming and tool use
- PDF input, citations and search results content blocks
- Adaptive thinking, effort and extended thinking
- Prompt caching (5-minute and 1-hour), token counting and 1M context windows
- The bash, text editor and memory tools

A design that reads PDF manuals, caches them and cites them fits all five. On Bedrock, the model needs a check: Claude Fable 5.2, Claude Mythos 5.2, Claude Opus 5.6 and Claude Sonnet 5.6 are served on `bedrock-runtime` only, where that endpoint's own limits apply. Token counting is unconfirmed there for Fable 5.2 and Mythos 5.2.